`GetVault` and `UpdateVault` handle all vault credential permissions on Claude Platform on AWS, since credentials have no AWS IAM actions of their own in the `aws-external-anthropic` namespace. `GetVault` authorizes the two credential reads, `GET /v1/vaults/{id}/credentials` and `GET /v1/vaults/{id}/credentials/{id}`. It never returns a credential's secret fields, which are write-only. `UpdateVault` authorizes creating, updating, archiving and deleting an individual credential.